**There's no "create skill" item in the Add menu of my Plugins page. Did Claude Desktop on 3P drop user-made skills?**

Skills are still supported. Unless your administrator restricts it, Claude Desktop on third-party (3P) lets you create a skill, upload one, or ask Claude to save one for you. In Claude Desktop 19.39161.1 or later, the **Add** menu on the **Plugins** page has no separate entries for skills. You work with skills through the two plugin items in that menu, **Create a plugin** and **Upload plugin**. So the lack of a skill-specific menu item on those versions is normal and isn't, on its own, a sign that your administrator turned skills off.